**Eligibility lists and enforcement status for user profiles in C#**

Listing, retrieving and downloading eligibility lists, with typed errors for those methods, became possible in the Anthropic C# SDK on 2026-12-07. That release, 13.18.0, also let callers filter by enforcement status when listing and added `programs`, `enforcement_status` and `enforcement_actions`. These belong to the beta user profiles resource, which kept its enrollment URL method, no longer sent a beta value by default, and matched the generally available resource's fields with `policy_attestations` added.